**Reading the summary out of the response**

*Python SDK, legal summaries. Just grab the first item in `response.content`? And what defaults for model and token limit?*

Select by type, not by position. Anthropic's example `summarize_document()` function returns the first block in `response.content` whose `type` is `"text"`. It takes the document text and a list of details to extract, and defaults to Claude Opus 5.6 with a limit of 16,000 tokens:

```python
import anthropic

client = anthropic.Anthropic()


def summarize_document(
    text, details_to_extract, model="claude-opus-5-6", max_tokens=16000
):
    details_to_extract_str = "\n".join(details_to_extract)
    prompt = f"""Summarize the following sublease agreement. Focus on these key aspects:

    {details_to_extract_str}

    Sublease agreement text:
    {text}
    """

    response = client.messages.create(
        model=model,
        max_tokens=max_tokens,
        messages=[{"role": "user", "content": prompt}],
    )

    return next(block.text for block in response.content if block.type == "text")
```

This version is shortened. The full one adds a `system` role and formatting instructions.